Lena, an operations analyst at a publishing house, is setting up a request in a graphical HTTP client to look up one member of her company's Anthropic organization. She has the URL and an API key, but the client's form asks which header should carry the key, and she doesn't want to guess.

Anthropic's example for the Claude API's Get User endpoint (`GET /v1/organizations/users/{user_id}`, a beta organization endpoint) sends the key as a bearer token. That means the `Authorization` header holds the word `Bearer`, a space, and then the key:

```bash
curl https://api.anthropic.com/v1/organizations/users/$USER_ID \
    -H 'anthropic-version: 2026-10-21' \
    -H "Authorization: Bearer $ANTHROPIC_API_KEY"
```

In her client, Lena creates a header named `Authorization` and enters `Bearer` followed by her key, which the curl example reads from the `ANTHROPIC_API_KEY` environment variable.